**Q: Surely the Claude Security plugin for Claude Code only analyzes source code? Our README and SECURITY.md are pretty stale, but I assumed that can't affect a vulnerability scan.**

It can. A scan weighs what your README and `SECURITY.md` say about trusted users and intended behavior, so keep both files up to date. If either one describes who is trusted or how the system is meant to behave, check that the description still matches reality before you run `/claude-security`.

Similar care applies to other context you supply. You can name up to 10 files in the scanned folder or type your own notes, and those should be current and trustworthy, because a wrong statement can hide a vulnerability.